**I turned thinking off in Claude Code but kept effort at xhigh, and now requests fail. Aren't those independent settings?**

Not entirely. With extended thinking off and an effort level above `high`, the model refuses the combination and the API rejects the request:

```text
API Error: Effort 'xhigh' isn't available with thinking turned off on this model · run /effort high to continue, or turn thinking back on (unset MAX_THINKING_TOKENS=0)
```

You have to give up one of the two. To keep thinking off, lower effort to `high` or below, for example with `/effort high`. To keep `xhigh`, turn thinking back on, for example by unsetting the `MAX_THINKING_TOKENS` environment variable if it's set to 0, or by removing `"alwaysThinkingEnabled": false` from your settings.